**Long and no-expiry webhook TTLs in MCP Events**

Long or no-expiry TTLs change what a Model Context Protocol (MCP) server has to store. The SDK guidance in SEP-3415, the Events Extension created 2026-10-05, states that a server configured to grant them MUST persist its webhook subscriptions for the lifetime it grants. It adds that SDKs SHOULD refuse a no-expiry cap unless the author has wired up durable storage. The appendix containing these rules is labeled non-normative.